**`BetaDeletedExternalStorage` object**

`BetaDeletedExternalStorage` is the object that the Claude API's beta Delete External Storage endpoint returns, with HTTP 200, when the deletion succeeds. It has three fields: `type`, which is always `"external_storage_deleted"`; `external_storage_id`, a string; and `id`, a deprecated string with the same value as `external_storage_id`.

```json
{
  "id": "estrg_01SDCCSbTxrXDpWc1phhtcfK",
  "external_storage_id": "estrg_01SDCCSbTxrXDpWc1phhtcfK",
  "type": "external_storage_deleted"
}
```